`group.workspace_id` and `group.user_profile_id` are fields in the Claude API's beta Get Cost By Dimension response (`GET /v1/organizations/analytics/cost`), each populated only when it is in `group_by[]`. `workspace_id` is the tagged ID of the workspace the usage occurred in. A Claude Platform organization's default workspace gets an ID, while a Claude Enterprise organization's default workspace, which is its only workspace, reads null. `user_profile_id` is the tagged `uprof_` ID of the user profile the usage was attributed to, and it is null for usage that named no profile.